A phased private rollout, opening with the first paying users and set to widen through the second half of the year, was the launch stage described in Anthropic's case study on Rocket Money. The product entering that rollout was Rowan, the company's Claude-based financial agent, which people use by sending text messages. Access was to grow in phases from that initial group of paying users.